**Q: My Claude API call in Python returned a response, but when I filter for text blocks I get an empty list. What happened?**

One cause is that the entire `max_tokens` budget went to thinking, leaving no text block in the response. Look at `response.stop_reason`: if it's `'max_tokens'`, raise `max_tokens`. The Claude Cookbook guide "Summarization with Claude" handles this case in a helper for the Anthropic Python SDK, which raises a `ValueError` reporting the stop reason:

```python
def get_text(response):
    text_blocks = [block.text for block in response.content if block.type == "text"]
    if not text_blocks:
        raise ValueError(
            f"No text block in response (stop_reason={response.stop_reason}); "
            "if stop_reason is 'max_tokens', raise max_tokens."
        )
    return "".join(text_blocks)
```

Without that check, joining an empty list would hand your code an empty string instead of an error.